Plugin evals in Claude Code, run with `claude plugin eval`, are meant for plugin and skill authors who already have something working and want to test its behavior, and for teams that gate plugin changes in CI. They serve three purposes: measuring how reliably the plugin leads Claude to the right outcome, catching regressions after the plugin changes or a new model is released, and showing what the plugin contributes compared with having no plugin.